**Asking Claude Code for ten parallel agents in plain language**

A request such as moving a codebase from sync IO to async can be handed to Claude Code as an ordinary prompt:

```
Migrate all sync IO to async. Batch the changes and launch 10 parallel agents with worktree isolation. Each agent should test its changes end to end, then put up a PR.
```

The setup step before this prompt is defining a subagent that runs in an isolated worktree, done by adding `isolation: worktree` to the agent's frontmatter.